**Just got our Enterprise Admin API key. What's a small first Python script to see which project tag keys exist, and where does the key go?**

Put the Admin API key, with the `read:project_tags` scope, in the `ANTHROPIC_API_KEY` environment variable and run this with the latest Anthropic Python SDK:

```python
import anthropic

client = anthropic.Anthropic()

for tag_key in client.beta.organization.apps.project_tag_keys.list():
    print(f"{tag_key.key}: {tag_key.id}")
```

The loop prints the name and ID of each tag key, the categories that your Claude Enterprise organization reports on, such as `cost_code`. You get active tag keys, with the newest first. Project tags are in beta, and the SDK sends the `ce-project-tags-2026-10-09` beta header for you.